`ant beta:agents:versions list` is the `ant` CLI command that lists the versions of a Claude Managed Agents agent, identified by `--agent-id`. In a shell script, that ID can come from another list command. The first line below stores the first agent ID returned by `ant beta:agents list` in `FIRST_AGENT`, and the second line passes it on and requests `jsonl` output:

```bash
FIRST_AGENT=$(ant beta:agents list --transform id --raw-output | head -1)

ant beta:agents:versions list --agent-id "$FIRST_AGENT" --format jsonl
```